An online course provider runs its Claude Enterprise MCP tunnel on Helm. Its engineer has deleted the setup-created certificate authority (CA) and must now run setup to get a new one. She considers picking up a newer chart in the same change.

The step calls for an upgrade at the chart version and digest in her records, with no further edit:

```bash
helm upgrade mcp-tunnel \
  oci://us-docker.pkg.dev/anthropic-public-registry/charts/tunnel:<chart-version>@<chart-digest> \
  -n mcp-tunnel \
  -f values.yaml &&
  kubectl -n mcp-tunnel rollout status deployment/mcp-tunnel &&
  kubectl -n mcp-tunnel get pods -l app.kubernetes.io/component=gateway
```

The second command shows the rollout status of the deployment, and the third lists the gateway pods. An install with another name uses it in place of `mcp-tunnel`. Teams on Argo CD start a manual sync instead of running `helm upgrade`. If setup fails, correct the error and run it again before moving on.